**`cmek_key_disabled`, `storage_bucket_unreadable`, and `customer_storage_refusal_unattributed`**

These three values can appear in `error.details.error_code` when a Safety Cases API message read (a request to read a flagged message) returns a 400 error.

| Code | Meaning |
|---|---|
| `cmek_key_disabled` | Your customer-managed key refused the read. |
| `storage_bucket_unreadable` | Your bucket refused the read. |
| `customer_storage_refusal_unattributed` | The key or the bucket refused, and Anthropic can't tell which. Check both. |

Correct the cause that the code names, then send the read again. An error that continues afterward should go to your Anthropic account team.